A tool with no official connector can still be linked by telling Claude "Connect to my ERP". A task done over and over becomes a named skill with "Automate this", and one link plus "Update my brand" applies the company's logo and colors to every page. These customization requests belong to Anthropic's Small Business plugin, whose Setup & building skills are build-connector, build-agent, brand-style, smb-router and smb-onboard.